**How to save teaching materials from Claude to MagicSchool**

These steps use the MagicSchool Connector, listed as MagicSchool AI on the Claude marketplace, which saves teaching content directly into an educator's MagicSchool Resource Library.

**1. Confirm that your organization has enabled the connector.** Whether it is available is your organization's decision, and importing depends on it being turned on.

**2. Choose the material.** The connector takes classroom-ready content, for example a lesson plan, an activity, planning notes or a reusable instructional resource.

**3. Ask Claude to save it.** The listing offers an example prompt for each of three uses:

- To save teaching content: "Save this lesson plan to my MagicSchool Resource Library."
- To create a reusable classroom resource: "Turn this activity into a MagicSchool resource I can edit and use later."
- To import planning materials: "Save these unit planning notes to MagicSchool so I can reuse them with my class."

Only one tool is named on the connector's listing:

```
import_document_to_resource_library
```

**4. Return to the material in MagicSchool.** Imported items sit in your Resource Library, and MagicSchool is where you access and edit them later.